During cleanups, the ops team at a fitness-coaching app sometimes deletes Google service accounts, and names get recycled later. The developer of its workout-plan generator worries that access to the Claude API tied only to an address could pass to a newly created account.

Workload Identity Federation (WIF) handles this in the federation rule, which matches claims in the Google identity token. The `email` claim is the human-readable service account address. The `sub` claim is the account's opaque numeric unique ID, which Google never reuses. The rule should match both:

```json
"match": {
  "audience": "https://api.anthropic.com",
  "claims": {
    "sub": "104892101234567890123",
    "email": "inference-worker@my-project.iam.gserviceaccount.com"
  }
}
```

Pinning `sub` protects the rule when an account is recreated with the same email. This command finds the ID:

```bash
gcloud iam service-accounts describe inference-worker@my-project.iam.gserviceaccount.com --format='value(uniqueId)'
```